**`system_changed` on every turn. Usual suspect?**

A value that differs per request and was interpolated into your system prompt, such as a timestamp or request ID. Cache diagnostics, the Claude API feature that compares a request with the previous one, returns `system_changed` when the `system` parameter is not the same across the two. Prompt caching needs a byte-for-byte identical beginning, so freeze the system prompt as a byte-stable constant. The varying value belongs in the new `user` message you are sending. In Python:

```python
SYSTEM = "You are an AI assistant analyzing a large document. <document>...</document>"

messages.append({"role": "user", "content": f"[{request_id}] Now section 2."})

response = client.beta.messages.create(
    model="claude-opus-5-6",
    max_tokens=1024,
    cache_control={"type": "ephemeral"},
    system=SYSTEM,
    messages=messages,
    diagnostics={"previous_message_id": prev_id},
)
```